**Q: We run JobBoss on a server in the back office. It's about ten years old, and there's no API, only a SQL database. I assume that rules us out for Claude for Manufacturing?**

It doesn't. The known-systems reference in the plugin's `custom-connector` skill says a large share of what runs in mid-market plants is on-prem, a decade old, and has a SQL database but no API at all. It calls that the normal case rather than a failure case, and says the access ladder, the skill's numbered tiers for reaching a system, answers it at Tier 4 or Tier 7. JobBoss is rated 4 or 7 together with Global Shop and E2, because these are typically on-prem SQL and an export is often the pragmatic answer.